**An expected validation warning in claude-for-legal**

Running `claude plugin validate` on a `claude-for-legal` plugin warns that a certain file will not be loaded as project context on install. That warning is anticipated, and relocating the file's content into a skill is the wrong response. The file was never meant as project context: it is a practice-profile template, which the `cold-start-interview` skill places at `~/.claude/plugins/config/claude-for-legal/<plugin>/CLAUDE.md` on the user's computer. The template in question is each plugin's own `CLAUDE.md`.